On Amazon Bedrock, Claude Code's background tasks go to the default Sonnet model or the primary model, in the session's own region, unless a Haiku model has been named. Naming one means setting `ANTHROPIC_DEFAULT_HAIKU_MODEL` or the older `ANTHROPIC_SMALL_FAST_MODEL`, which is deprecated. Once either is in place, you can send the Haiku-class model to a different AWS region. The environment variable for that region, on Amazon Bedrock and on Amazon Bedrock Mantle, is `ANTHROPIC_SMALL_FAST_MODEL_AWS_REGION`.